A localization specialist asks Claude Code to fix a typo in an old Japanese help file, and the change is refused. A neighboring file edits without trouble.

The difference is encoding. Claude Code's Edit, Write, and NotebookEdit tools will not change a file that is not valid UTF-8 and also lacks a little-endian UTF-16 byte-order mark, the marker bytes at the start of a file that announce that encoding. Her help file holds non-ASCII text saved as Shift-JIS, a legacy encoding, so it falls into the refused group.

Other refused files include non-ASCII text saved in Windows-1252 or similar legacy encodings, binary files, and files meant to be UTF-8 that contain an invalid byte sequence.